Clear success criteria give Claude Code a definite target when it writes an implementation, and code written toward such a target is often more robust. Tests written before the feature code supply those criteria, since Claude can keep working until they all pass. That is the benefit of choosing the test-driven development workflow in Claude Code.